Capping what a Claude Managed Agents session can spend has to be decided at creation. An existing cap can later be changed or removed, while a session that started uncapped cannot gain one. The limit is a hard cap, and its amount is written in cents: a $5 ceiling is "500". That amount sits beside `currency` inside `max_list_cost`, giving the shape `{type: "limit", max_list_cost: {amount, currency}}`, which is passed in the optional `budget` parameter.